**I searched the Claude Console for a switch to turn on SDK tracing and found nothing. What am I missing?**

SDK tracing isn't a Console setting. The two kinds of OpenTelemetry tracing for Claude are configured in different places. SDK tracing is set up in your code: install the Anthropic SDK and register a tracer provider. API tracing, where the Claude API produces the spans, is the one configured outside your application. You enable it by adding a destination, either in the Claude Console or through the Admin API. If you want a request's SDK and API spans in one trace, do both jobs: the tracer provider in code and the destination in the Console or Admin API.